**Checking permission before starting raw recording**

Starting a raw recording with the Zoom Meeting SDK for Windows needs host, co-host or recording permission, so the Zoom plugin in Anthropic's knowledge-work-plugins repository shows a check first. The controller comes from `meetingService->GetMeetingRecordingController()` and is tested for null. When the check passes, recording begins with `StartRawRecording()`. When it fails, the code prints what is missing, requests the privilege, and returns false:

```cpp
SDKError canStart = recordCtrl->CanStartRecording(false, 0);
if (canStart == SDKERR_SUCCESS) {
    SDKError err = recordCtrl->StartRawRecording();
    // returns true if err == SDKERR_SUCCESS, otherwise false
} else {
    std::cout << "Need host/cohost/recording permission" << std::endl;
    recordCtrl->RequestLocalRecordingPrivilege();
    return false;
}
```

The plugin names this example function `CheckAndStartRawRecording()`.